**Q: I thought effort only went low, medium, high. A coworker says there are more levels. Who's right, and where does the setting go?**

Your coworker is right. The Claude API's `effort` setting has five valid values: `low`, `medium`, `high`, `xhigh` and `max`. It lives inside the `output_config` object and sets how much effort the model puts into its response:

```json
{"output_config": {"effort": "xhigh"}}
```

The trade-off is time. Higher effort levels may result in more thorough analysis but take longer. Both `output_config` and its `effort` field are optional, and the beta `POST /v1/messages/count_tokens` endpoint accepts them, so you can keep the setting in a body that you count.